**Added a tunnel route for our auth server. What goes in the OAuth fields now, and how do I prove it's working? (MCP tunnel, Claude Enterprise.)**

Use the new route's tunnel hostname in two places in the Tunnel OAuth configuration: **Token endpoint**, and **Registration endpoint** if your configuration has one. You set this configuration with an Owner, meaning someone with the Owner or Primary Owner role in the organization. Members have to connect again after the change.

For proof, run a sign-in and read the tunnel proxy's log while it happens. Look for two things there: the token request arriving at the proxy, and the authorization server answering it.